Bug reports about the meeting feature in a company's Mac app reach Marguerite, a support engineer, with titles as vague as "it doesn't work." She wants a few labels for sorting them before they go to developers. Since the app is a Zoom Meeting SDK integration, she borrows the categories from the Zoom plugin for Claude in Anthropic's knowledge-work-plugins repository. Its macOS Lifecycle Workflow reference lists four failure domains, meaning areas where an integration fails:

- Auth/signature mismatch.
- Join/start parameter mismatch.
- Delegate/controller ordering issues in custom UI mode.
- Feature-level permission or role mismatch.

Marguerite creates one label per domain. For each new report she asks which of the four it points to: authentication and its signature, the parameters used to join or start, the order of delegates and controllers when the app runs in custom UI mode, or the permission or role needed for a particular feature.